**Q: I've seen the five closing options in the ip-legal plugin. I assume a trademark clearance run always ends with those same five, word for word?**

A: Not so. The `clearance` skill in the ip-legal plugin of Anthropic's claude-for-legal repository tells Claude to end with a next-steps decision tree, following the `## Outputs` section of the plugin's CLAUDE.md, and to customize the options to what the triage just produced. The five default branches are draft the X, escalate, get more facts, watch and wait, and something else. The skill calls them "a starting point, not a lock-in." Claude presents the options and leaves the choice to counsel. In the skill's words, "The tree is the output; the lawyer picks."